The `cold-start-interview` skill of Anthropic's Commercial Counsel plugin (`commercial-legal`, in anthropics/claude-for-legal) ends Part 0, which covers who is using the plugin and what is connected, by recording results in the plugin config at `~/.claude/plugins/config/claude-for-legal/commercial-legal/CLAUDE.md`. Claude writes `## Who's using this` and `## Available integrations` immediately after `## Who we are`. It also updates `## Outputs` so that the work-product header, the label placed on the plugin's outputs, is conditional on the user's role.